**Install GitHub App** is the control that an Owner or Claude Ship admin clicks to give the Claude GitHub App access to a repository during setup of Claude Code's Code Review. Access matters because the **Add a repository** dialog lists a repository only if the app can access it. The control's position varies. With no repositories listed, it is a button in the dialog. When the dialog does list repositories, it sits at the bottom of the dialog's GitHub organization filter menu.